The inventory figures in Kwame's table look wrong this morning, and he suspects an overnight load changed them. He wants to see the table as it stood earlier, and it is stored in Delta Lake on Databricks.

Delta Lake's time travel feature queries an earlier state of a table. The `sql-queries` skill in Anthropic's data plugin shows two ways to write it in Databricks SQL, by timestamp or by version number, along with a command that shows the table's history:

```sql
-- Time travel
SELECT * FROM my_table TIMESTAMP AS OF '2024-01-15'
SELECT * FROM my_table VERSION AS OF 42

-- Describe history
DESCRIBE HISTORY my_table
```

Kwame can begin with `DESCRIBE HISTORY` to look at the table's history. If he knows the date he cares about, `TIMESTAMP AS OF` fits; if he knows the version number, `VERSION AS OF` does.